CONTRIBUTING.md in Anthropic's anthropics/claude-desktop-buddy repository opens with one line: "The best contribution is a fork." The repository holds firmware for an ESP32 desk pet that connects to Claude for macOS and Windows over BLE (Bluetooth Low Energy). Its maintainers say they would rather developers build the thing they want than bend this project into it, so the file points people toward forking the repository and making the copy their own.